Managed Agents handles thinking on its own when an agent runs on a Claude 4.5 model. It switches on manual thinking, meaning thinking against a set token budget, and it uses a fixed budget that the developer cannot change. This differs from the Messages API, where extended thinking lets each request choose its own number through `budget_tokens`. In Managed Agents the developer supplies no such number.